**Expiring old Agent SDK transcripts in Postgres**

To expire stored transcripts on a schedule that matches your compliance requirements, run a recurring statement that removes rows older than a cutoff, or partition the table by its `mtime` column:

```sql
DELETE FROM claude_session_store WHERE mtime < $cutoff
```

One of these measures is needed because nothing expires automatically. The `claude_session_store` table is written by `PostgresSessionStore`, the reference `SessionStore` implementation for Postgres in the Claude Agent SDK for Python, and that adapter does not remove rows unprompted.